**Whenever I ask an AI about my experiments I get bland advice that could apply to any lab, and next session I have to explain my project all over again. Is that just how these tools are?**

The Claude Academy course AI Fluency for Scientists (beta) ties this to missing context: AIs tend to give generic answers unless they have context about your work. Its section "Give AI the context and goals it needs" deals with both of your complaints. It shows what an AI needs to know in order to be helpful, and it shows how to make that context persist between sessions. By the end of the section you have an AI that already knows your research, methods and goals, along with five experiments to try with it.